# What exit code 2 means in Claude Code hooks

A hook is a user-defined handler that Claude Code runs at a point in its lifecycle, called an event. A command hook exits with code 2 to say "stop, don't do this." The code has no single effect, because some events come before an action that can still be blocked, while others report something that already happened or can't be prevented.

**Events before an action.** Exit 2 blocks the tool call on `PreToolUse`, the prompt on `UserPromptSubmit`, the expansion on `UserPromptExpansion`, and compaction on `PreCompact`. On `PreModelSwitch` it blocks the model switch and shows stderr to the user. On `PreSkillShellCommand` it blocks the command, and the skill loads without that command's output.

**Events about finishing work.** Here the blocked action is stopping. Exit 2 on `Stop` prevents Claude from stopping, so the conversation continues. On `SubagentStop` the subagent doesn't stop, and on `TeammateIdle` the teammate keeps working instead of going idle. A `TaskCompleted` hook prevents the task from being marked completed, and a `TaskCreated` hook rolls back the creation.

**Events after a tool call.** `PostToolUse` and `PostToolUseFailure` can't block, since the tool already ran or already failed. Exit 2 only shows stderr to Claude. `PostToolBatch` differs despite its similar name: exit 2 there stops the agentic loop before the next model call.

Two cases need separate care. A hook that exits 2 and also sets `continue: false` in its JSON output can get a different result from the one listed for its event. Hooks that set `async` have their own rules for exit 2.